**Q: PHP SDK: how do I send a field that `messages->create()` has no argument for?**

Put it in the request options. The Anthropic PHP SDK's `Anthropic\RequestOptions` has three slots for extra or undocumented values, and they work on any endpoint: `extraQueryParams` for the query string, `extraBodyParams` for the body, and `extraHeaders` for headers.

```php
use Anthropic\RequestOptions;

$message = $client->messages->create(
    maxTokens: 1024,
    messages: [['role' => 'user', 'content' => 'Hello, Claude']],
    model: 'claude-opus-5-6',
    requestOptions: RequestOptions::with(
        extraQueryParams: ['my_query_parameter' => 'value'],
        extraBodyParams: ['my_body_parameter' => 'value'],
        extraHeaders: ['my-header' => 'value'],
    ),
);
```

Mind the spelling of keys. Inside these arrays, use the Claude API's own names, such as `max_tokens`, rather than the PHP argument form `maxTokens`.